**Annotated file: `research-agent/.claude/commands/fact-check.md`**

This Markdown file in Anthropic's repository anthropics/claude-agent-sdk-demos defines the `/fact-check` slash command of the repository's multi-agent research system. A user runs it as `/fact-check <claim>` in order to check a claim or verify a piece of information. The notes below cover how the file opens and what it asks the report body to contain.

*The opening lines*

```
---
description: Fact-check claims or verify information
argument-hint: "<claim or statement to verify>"
---

Fact-check the following claim: $ARGUMENTS
```

The block between the two `---` lines is YAML frontmatter, meaning metadata placed ahead of the prompt text. It holds two fields. `description` states what the command does, and `argument-hint` names the input that the command expects. The first line of the prompt follows, and `$ARGUMENTS` is the placeholder through which the user's claim is inserted.

*The report body*

Near its end, the file gives a template titled FACT CHECK REPORT. Beneath the template's header come four labelled sections:

```
SUMMARY:
[1-2 sentence summary of finding]

DETAILED ANALYSIS:
[Component-by-component breakdown]

KEY SOURCES:
[List of primary sources used]

IMPORTANT CONTEXT:
[Any context needed to fully understand]
```

The bracketed text says what Claude is to put in each place. The summary is held to one or two sentences, the analysis goes through the claim one component at a time, the source list names the primary sources used, and the last section carries whatever context is needed for full understanding.